`platform_agent_session_resource_deleted` appears in the Claude API's compliance activity feed, `GET /v1/compliance/activities`, when a resource attached to an agent session was removed. The object, `PlatformAgentSessionResourceDeleted`, gives the removed resource in `resource_id` and the session that the resource belonged to in `session_id`. An excerpt, with the other fields omitted:

```json
{
  "type": "platform_agent_session_resource_deleted",
  "resource_id": "resource_01HX...",
  "session_id": "session_01HX..."
}
```